**Resumption token: when it arrives**

The resumption token in Resumable Messages, a Claude Platform beta (header `resumption-2026-10-08`), is delivered only at the end of a response. This limits what can be resumed. If the connection drops during the first request of a turn, you can't resume that request, because no token has arrived. Use the error recovery steps for streaming messages in that situation.